Amara, a support lead, pasted her ticket-triage instructions into a file for her team's Claude Code plugin. The file starts straight with prose, and a second file she copied from a colleague has a mangled header.

Skill, agent, and command files in a plugin carry YAML frontmatter, a metadata block written between `---` delimiters. When `claude plugin validate` runs against a plugin directory, it reports missing or invalid frontmatter with `No frontmatter block found` or `YAML frontmatter failed to parse: <error>`. Amara adds the block to the first file and repairs the YAML in the second.

`No frontmatter block found` is a warning, and it fails validation only when the command runs with `--strict`. A plain run therefore doesn't fail because of that message, so she should read the output and not only the final result.